# Design note: adopting the Anthropic Java SDK in a service that still runs on Java 8

**Context.** An inventory service built with Gradle runs on Java 8 and needs to call the Claude API. The team asked whether a JDK upgrade has to come first.

**Decision.** Use the Anthropic Java SDK on the current JDK. Its minimum is Java 8, so the service qualifies as it stands. Because the SDK's API calls do not change from one supported JDK to another, code written now will not need its Claude calls rewritten after a later upgrade.

**Why this library.** The SDK is Anthropic's way for Java programs to reach the Claude API. Requests are assembled with the builder pattern, in which chained method calls set the fields of an object and a final `build()` call produces it. Both synchronous and asynchronous operations are available, so the service can use either style.

**Dependency.** One line goes into the Kotlin DSL build script, naming the artifact `com.anthropic:anthropic-java`:

```kotlin
implementation("com.anthropic:anthropic-java:3.27.0")
```

**Consequence for copied examples.** Anthropic publishes its Java samples as JDK 25 compact source files, a format whose entry point is a bare `void main()` and whose output goes through `IO.println()`. Anyone who brings a sample into this Java 8 codebase makes two edits:

1. Change every `IO.println(...)` to `System.out.println(...)`.
2. Move the statements into `public static void main(String[] args)` inside a class.

The lines that create the client, build the request and send it are left exactly as published.